`directory_sync_enabled` is the `control` value in the sample Security posture activity below, which is one element of the `data` array returned by the Compliance API Activity Feed. Beside it sit `action`, `status` and `type`, plus the activity's `id`, a UTC `created_at`, two organization identifiers and an `actor` object.

```json
{
  "id": "activity_01Hq7ZtYc4Vb2NmKx8RsPd3W",
  "type": "org_security_control_attestation_updated",
  "created_at": "2026-10-20T15:04:00.220114Z",
  "organization_id": "org_01JuY4bkwkH1x4PodBJaWmh2",
  "organization_uuid": "91012d09-e48b-438e-a489-1bebfd8fa6f9",
  "actor": {
    "type": "user_actor",
    "email_address": "priya@example.com",
    "user_id": "user_01WxYzAbCdEfGhJkMnPqRsTu",
    "ip_address": "192.0.2.34",
    "user_agent": "Mozilla/5.0..."
  },
  "control": "directory_sync_enabled",
  "action": "attested",
  "status": "accepted_risk"
}
```